Priya trains new staff at a consultancy that often deals with French clients. She is writing a one-page guide to a company-lookup plugin her colleagues use in Claude, and she wants the exact names of everything it offers.

The Contract-Factory — Sociétés & SIREN plugin has five tools:

- `check_name_availability`
- `get_company`
- `get_dirigeant_companies`
- `get_etablissements`
- `search_company`

Her guide can set these names beside the functions that the plugin's marketplace listing describes. Users can search a French company by name or SIREN number, get its full profile, list its establishments with their SIRET numbers, find every company a person manages, and check whether a company name is taken before incorporating. The data is official information from France's National Business Register (RNE), offered by Contract-Factory, a French platform for creating and managing companies.